"What does AI know about me?" belongs to the "Learning the basics" part of Claude Academy's "How AI works" collection. Its starting point is that people sometimes ask AI things they would not broadcast, such as medical questions, money worries, and emails they are nervous to send. The entry addresses what an AI actually knows once it has been given details like these.